**Q: I'm scripting with the Claude Platform CLI and want more than one experimental feature on for a command. Do I repeat something, or join the names?**

Both styles are accepted. The CLI enables Claude API beta features through the `--beta` flag. You can give that flag once, with the beta names joined by commas:

```
--beta feature1,feature2
```

Or you can write the flag again for each name:

```
--beta feature1 --beta feature2
```

Either form enables both betas, so pick whichever is easier to generate in your script. `feature1` and `feature2` are placeholders: replace them with the exact beta names documented for the features you want, such as `context-management-2025-06-27` for context editing.